**Annotated settings sheet: an overnight spreadsheet-migration agent on Claude Opus 4.7**

The agent works for several hours, reading screenshots of a legacy spreadsheet tool and rewriting its logic as code. These are planning notes, not request syntax.

```text
model:        claude-opus-4-7
effort:       xhigh
beta header:  task-budgets-2026-03-13
images:       up to 2,576 pixels on the long edge
```

**Effort.** Anthropic added the `xhigh` effort level on Claude Opus 4.7 on April 16, 2026, one step above `high` and one below `max`. It was tuned for agentic and coding tasks that run longer than 30 minutes with token budgets in the millions, which describes this job. It required no beta header.

**Beta header.** The single header on the sheet belongs to task budgets, which launched in beta on Claude Opus 4.7 the same day. A task budget was a token allowance for a full agentic loop, covering thinking, tool calls, tool results, and output. Claude Opus 4.7 saw a running countdown and used it to prioritize work and to finish gracefully as tokens were consumed. The budget was advisory, so the team treats it as guidance for the model's pacing and does not describe it as an enforced ceiling.

**Images.** The last line is a limit and needs no switch. High-resolution image input came with Claude Opus 4.7 automatically and without a beta header, raising the long-edge maximum from 1,568 to 2,576 pixels to improve computer use, screenshot understanding, and document analysis. Images might use up to approximately 3x more image tokens than on prior models. If screenshots come back as tool results, they fall within what the task budget covers, so an estimate taken from an older model may be too small.